**check_environment.py: Step 1 of nextflow-development**

`scripts/check_environment.py` is the script run in Step 1 of the `nextflow-development` skill, found in Anthropic's Bio-Research plugin. The skill says to run it first, warning that the pipeline will fail without a passing environment.

```bash
python scripts/check_environment.py
```

All critical checks must pass. If any fails, the skill tells Claude to provide fix instructions, and it adds: "Do not proceed until all checks pass." HPC and Singularity setups are covered in the skill's `references/troubleshooting.md` file.